`client.Messages.Batches.Retrieve` fetches the current state of a message batch in the Anthropic C# SDK. It takes the batch's ID, available as `batch.ID`, and is awaited. On the object that comes back from the Claude Message Batches API, `ProcessingStatus` tells whether work is done: the value `"ended"` marks a batch that has finished processing.

```csharp
batch = await client.Messages.Batches.Retrieve(batch.ID);
if (batch.ProcessingStatus != "ended")
{
    Console.WriteLine("Not finished yet");
}
```